A small-business owner wants a hoverable revenue chart as one file, with no build tools to install. The graphing skill in the claude-tag-data-viz plugin (anthropics/claude-tag-plugins) writes interactive charts as Recharts components in plain `React.createElement`, with no JSX and no build step:

```python
component = """
(function () {
  var e = React.createElement
  var R = window.Recharts
  var DATA = window.__CHART_DATA__
  function App() {
    return e(R.ResponsiveContainer, { width: "100%", height: 420 },
      e(R.LineChart, { data: DATA },
        e(R.XAxis, { dataKey: "x" }), e(R.YAxis, null),
        e(R.Line, { dataKey: "y", stroke: "ACCENT", isAnimationActive: false })))
  }
  ReactDOM.createRoot(document.getElementById("root")).render(e(App))
})()
"""
ck.write_html("out/report.html", data, component, title="What the chart shows")
```

Placeholders like `"ACCENT"` are replaced with real colors from the chartkit theme. Keeping `isAnimationActive: false` makes the chart complete the moment the file opens.